A team that uses its self-hosted Claude Managed Agents server purely through the API can stop the server from serving its web console without interrupting API use of agents and sessions. Two steps are involved: edit the settings file, then restart the servers. The edit looks like this:

```yaml
console:
  serve: false
```

If a `console` section already exists in the file, add `serve: false` to it. Otherwise, add the whole section.